**Q: Is a scoped org policy exception for just the two STS calls confirmed to get through Test setup for an EFS S3 bucket?**

It isn't confirmed. For Enterprise Frontier Safeguards (EFS) customer-owned storage on Amazon S3, a beta feature, an AWS organization policy exception limited to `sts:AssumeRole` and `sts:SetSourceIdentity` should be enough. These calls come from roles in Anthropic's AWS account named with the prefix `anthropic-storage-broker-` or `anthropic-review-broker-`. However, the only configuration under which Anthropic has seen **Test setup**, the check in the Claude Console's **Connect storage** dialog, pass is the account-wide exception. Treat the narrow version as expected to work but unproven.